**The Bloodwork plugin for Claude: an overview**

Bloodwork is a plugin listed in the Claude marketplace. It brings a person's blood test results into Claude. The listing describes three things that it offers: every value set against the range used by the person's own lab, the way each value moved over time, and the reference for any marker. A marker here means a single measured item in a blood test.

Three parts make up the plugin. The first is a connector, also called Bloodwork, which connects to mcp.bloodwork.md. The other two are skills, and their names are bloodwork-own-results and bloodwork-reference.

The skill bloodwork-own-results deals with personal data held in Bloodwork. It reads the person's reports, follows one marker over time, and shows what the lab flagged as high or low. It is meant for the moments when a person asks about their own blood tests.

General knowledge about tests is the job of bloodwork-reference. That skill looks tests up in the Bloodwork reference, where it can find what a marker measures and that marker's published reference ranges. It also finds which tests belong to a panel and which tests are followed for a condition.

Two kinds of range therefore appear in the plugin. One is the lab's own range, against which a person's values are shown. The other is the set of published reference ranges that bloodwork-reference looks up for a marker.